A session state such as `idle`, a directory such as `/mnt/workspace` and an identifier such as `sesn_011CZkZAtmR3yMPDzynEDxu7` are reported for a Managed Agents session on Amazon Bedrock in the fields `status`, `working_directory` and `id`. At the same top level sit `created_at`, `updated_at` and `archived_at`; `created_by` and `execution_identity`; `stats`, `usage` and `budget`; `agent`, `environment_id`, `resources` and `resource_arn`; and `title`, `type`, `metadata` and `outcome_evaluations`. Together these make up the sample 200 body of the Claude API's beta Get Session (Amazon Bedrock) endpoint.